**Q: My colleagues are wary of training written only by a tech company. Who actually made the AI Fluency for pK-12 Train the Trainer course?**

Two organizations made it together. This Claude Academy course came out of a partnership between Anthropic and the American Federation of Teachers (AFT). Anthropic is a frontier AI safety company and the maker of Claude. The AFT is a union of professionals in education, healthcare, and public service. You can tell your colleagues that a tech company was not the only author: AI Fluency for pK-12 Train the Trainer is described as built by educators, for educators.